Dmitri builds internal tools for an accounting firm that wants each phone record labeled with a code for the client involved. He wrote one function for one kind of record and plans to reuse it for the other by changing only the URL.

Changing the URL is not enough, because the Zoom Phone API uses a different HTTP method for each record type when adding a client code. The Phone reference in the partner-built Zoom plugin, in Anthropic's knowledge-work-plugins repository, shows both:

```
PATCH /phone/call_history/{callLogId}/client_code   addClientCodeToCallHistory
PUT   /phone/call_logs/{callLogId}/client_code      addClientCodeToCallLog
```

A call history takes PATCH, under operation ID `addClientCodeToCallHistory`. A call log takes PUT, under `addClientCodeToCallLog`. Both paths end in `client_code` and both name their parameter `{callLogId}`, which makes them easy to confuse, so Dmitri's function has to switch the method along with the path.